**Paying for partial output from Claude Fable 5**

If Claude Fable 5 has begun streaming an answer and a safety classifier then cuts it off, the input tokens and the portion of output delivered up to that point are charged at normal rates. This holds for every block category, unlike blocks before any output, whose billing depends on `stop_details.category`. A request stopped in this way, with output already under way, is called a mid-stream block.